# Worked example: a long refactoring run with the Claude Agent SDK for TypeScript

A developer builds an agent that refactors a large repository over many tool calls. Three problems come up, and each maps to a feature of the Claude Agent SDK for TypeScript.

**Token spend is unpredictable.** The developer sets the `taskBudget` option, which version 0.2.84 added for API-side token budget awareness. Its purpose is to let tool use be paced within a token limit. To type the application's effort setting, the developer uses `EffortLevel`, which the same release exported. At that time the type was:

```ts
type EffortLevel = 'low' | 'medium' | 'high' | 'max';
```

**An edit is blocked late in the run.** A file was read early, and that `Read` has since been removed from context. The host sends the `seed_read_state` control subtype, introduced in 0.2.83, which seeds `readFileState` with `{path, mtime}` for the file. `Edit` then works without the originating `Read` in context. To see which categories are consuming the context window, the developer calls `getContextUsage()`, a control method from 0.2.86.

**The run ends and the cause is unclear.** Since 0.2.91, result messages can carry `terminal_reason`, which reports why the query loop terminated. With `result` as the result message:

```ts
if (result.terminal_reason === 'max_turns') {
  console.log('Query loop ended with max_turns');
}
```

Other values include `completed`, `aborted_tools` and `blocking_limit`. Because the field is optional, the code also handles its absence. Version 0.2.91 additionally made `'auto'` part of the public `PermissionMode` type, so typed configuration can name that mode.